**I have ideas about notifying a client when an agent's task finishes. Last I checked, the MCP agents group handled Tasks, so is that where this belongs?**

That information is out of date. Tasks scope moved from the agents group to the Tasks and Events Working Group (Tasks and Events WG) on 2026-10-16. In the Model Context Protocol (MCP) community, the Tasks and Events WG owns Tasks, general event delivery, callback mechanisms, and proactive task-status and completion notifications. The Agents Interest Group doesn't own those topics, and its charter puts Tasks, event delivery, and callbacks out of scope. Its role toward the Tasks and Events WG is to provide use cases and requirements as input.